**Textbook passage: external state and side effects in evals of Claude applications**

An eval of a Claude application is most informative when it runs the real entry point, the code that turns a user's input into the output that matters, and measures what really happened. That is the preferred method, and two properties of a flow can get in its way.

The first is live external state. A flow that queries a database, a search index or a customer's private documents can be evaluated reproducibly only with fixtures (fixed copies of the data) or a test instance. Whether either exists influences every later decision, so the question belongs at the scoping stage.

The second is side effects. Tools that send emails, write to databases or delete files act on the real world. When such effects make a run unsafe, or when the state that a tool depends on has changed so that a run can't be reproduced, those tools are stubbed: replaced by stand-ins, which may replay canned tool results. These two conditions are the only grounds for stubbing.

Stubbing alters what the grader examines. Consider a library assistant with a tool that emails overdue notices. With that tool stubbed, no email exists to inspect, so the eval grades the tool calls that the model made and the text of its response instead of the downstream effect.

The grader's material also depends on the form of the flow's output, which may be text, JSON, a tool trajectory (the sequence of tool calls) or a file. Reading the entry point's code before building the eval settles which of these applies.